A bare statement such as "the retry loop never exits" does not satisfy the reporting schema in Anthropic's Python orchestration mode example (Claude API, `claude-opus-5-6`). A subagent, meaning one parallel agent working on a single subtask, must also say how it checked the statement, by pointing to a file, a line or command output, and must give it a rating. The one-sentence statement goes in `claim`, the verification in `evidence` and the rating in `severity`. All three are mandatory for every entry of the `findings` array that the subagent passes to the `report_findings` tool:

```python
"required": ["claim", "evidence", "severity"],
```